**32000 Hz, not 44100 Hz, for Zoom raw audio**

The number to pass to FFmpeg tools for raw PCM audio captured with the Zoom Video SDK is 32000 Hz. A developer who assumes 44100 Hz runs into the problem that the Zoom plugin's raw audio capture guide for Windows titles "Wrong Sample Rate in FFmpeg". The guide's remedy is to state the right value through the `-ar` sample rate flag, as its playback command for a mono file does.

```cmd
ffplay -f s16le -ar 32000 -ac 1 audio.pcm
```